An organization on Claude Platform (Claude Console) has no access to calls such as `GET /v1/organizations/plugins/{plugin_id}/shares`, which lists who a member-owned Plugin is shared with. Neither does an organization with HIPAA readiness enabled. Before building an integration on that endpoint, confirm that the organization is on Claude Enterprise and that HIPAA readiness is off, because those are the availability conditions of the Claude Plugins API.